**After a rollback through the Claude Enterprise Plugins API, our new uploads stopped going live on their own. Where's the unpin switch? I can't find it in claude.ai either.**

There isn't one. Each successful call to `POST /v1/organizations/plugins/{plugin_id}`, which sets the version members are served, pins the plugin to that version. The plugin then shows `served_version_pinned: true`. Neither the Plugins API nor claude.ai can unpin it.

On a pinned plugin, a version uploaded through the API is stored and waits for someone to choose it, so your pipeline has to promote each build by sending its ID as `served_version_id`.

Pinning does not require switching versions. If a plugin is unpinned and you send the version it already serves, it becomes pinned, and later uploads are no longer served automatically.